**The setup step that Claude leaves to the user**

A data scientist asked Claude to get the `docker/` self-hosted sandbox demo from anthropics/claude-quickstarts running. Claude created the resources with `ant apply`, then handed one task back to her.

That task is the environment key, the credential with which the host polls the environment for sessions. In the poller demos, the user has to mint it in the Console: Environments, then the environment that `ant apply` created, then Keys. The environment's `env_...` ID appears in the apply output and in `claude-lock.json`.

She then copies the example file:

```sh
cp .env.example .env
```

and pastes the key into `.env`:

```
ANTHROPIC_ENVIRONMENT_KEY=...
```

The example line is commented out, so it must be active for `start.sh` to pick it up. The repository's `CLAUDE.md` runbook tells Claude never to echo or log the key.